**Two ways to say where**

Every browser action aimed at a spot on a page has to identify that spot, by element or by position. The Claude API's browser use tool (`browser_toolset_20260801`) carries this in an object called `target`. With `"type": "ref"` and a `ref` string it is a `RefTarget`; with `"type": "coordinate"` and whole-number viewport pixels `x` and `y` it is a `CoordinateTarget`. Parameters open to both forms are labeled `Target`. This `left_click` input uses a position:

```json
{ "target": { "type": "coordinate", "x": 520, "y": 88 } }
```